Your live application could see its requests refused if you run Enterprise Frontier Safeguards (EFS) setup on the Google Cloud project that it already depends on. For that reason, a company preparing to offer EFS (beta) to its own customers on Claude models on Google Cloud (Google managed) leaves its production project alone. What the setup asks for is a project without production traffic, used only for end customers who have EFS.